The `agent_with_overrides` form lets one Claude Managed Agents session depart from its agent's configuration. It is a way of writing the `agent` value passed at session creation (in the PHP SDK, to `$client->beta->sessions->create`), and it can replace `model`, `system` or `tools`, which are normally set on the agent object. Its scope is that single session: other sessions that reference the same agent are not covered by the override. The session still needs an agent that already exists, so the form does not replace creating one with `$client->beta->agents->create()`.